**Joining a support tooling team on Monday and inheriting a Claude ticket router modeled on Anthropic's guide. What does the main function do, start to finish?**

In Anthropic's ticket routing guide, the deployed Python function is `classify_support_request(ticket_contents)`, and it works in five steps:

1. It builds the classification prompt around the ticket text.
2. It sends that prompt to Claude (`claude-haiku-5-5` in the example) through the Claude API.
3. It stops with an error if Claude declines the request.
4. It uses regular expressions to extract two pieces from the reply: a one-sentence summary inside `<summary>` tags and the intent, meaning the ticket's category label, inside `<intent>` tags.
5. It hands both values to the caller with `return summary, intent`.

Your calling code can then use each value separately, for example by letting the intent alone decide who receives the ticket.